# Type Guide: Five Names Used by Message Batch Code in the Anthropic Rust SDK

Rust programs that call the Claude API's Message Batches API, which processes a set of message requests as one job, draw on two modules. Four batch types live in `anthropic::types::messages::batches`. `StopReason` lives one level up, in `anthropic::types::messages`.

```rust
use anthropic::types::messages::StopReason;
use anthropic::types::messages::batches::{
    BatchCreateRequest, BatchCreateRequestParams, MessageBatchProcessingStatus, MessageBatchResult,
};
```

| Type | Role |
|---|---|
| `BatchCreateRequestParams` | Holds the model, messages and `max_tokens` for one batched request. A batch entry takes this type, not `MessageCreateParams`. |
| `BatchCreateRequest` | Pairs those parameters with a `custom_id` that the caller chooses. |
| `MessageBatchProcessingStatus` | Describes the whole batch through `batch.processing_status`. |
| `MessageBatchResult` | Describes the outcome of one request through `line.result`. |
| `StopReason` | Tells why a returned message stopped. |

The last three types answer questions at narrowing levels.

At the batch level, a program calls `batches.retrieve(&batch.id).await?` repeatedly, pausing 60 seconds before each call, until the status is `MessageBatchProcessingStatus::Ended`. Here `batches` is `client.messages().batches()`.

At the request level, `MessageBatchResult` is an enum. Match `Succeeded(result)` and `Errored(result)` by name, then add a catch-all arm such as `other` for canceled or expired requests, where `other.kind()` reports which kind occurred.

At the message level, `Succeeded` is not proof of a complete answer, since the message inside may have been refused or cut off. Inspect `result.message.stop_reason`, take `result.message.text()` when the value is `Some(StopReason::EndTurn)`, and send any other stop reason down a separate path.